**Q: My bulk update sets `mention_only` on all our channels. Should I expect any to refuse it, assuming the JSON is well formed?**

Yes, some may. Certain Slack channels can't store a Claude Tag reply mode at all, and that group can include a channel stored under an Enterprise Grid's ID. For these channels, the Claude Tag API (beta, for Claude Enterprise organizations) answers any non-`null` `reply_mode` with a `400`, so switching from `{"type": "mention_only"}` to another mode won't help.

Those channels keep whatever mode people choose in Slack. If you want Claude to reply only when @-mentioned there, someone has to pick that mode in Slack. Let your bulk job log these refusals and carry on with the remaining channels.